Consistent terminology, concrete examples and clear workflow steps are three writing standards on Anthropic's core quality checklist for Agent Skills, the instruction packages that Claude reads from `SKILL.md`. Consistent terminology has to hold throughout the Skill, from start to finish. Examples should be concrete and not abstract, such as the actual command `python scripts/pdf_to_images.py form.pdf` for a script the author has written. Workflows should be laid out as clear steps, for instance a numbered list.